# Code review: summarizing credential changes on an MCP directory listing

This Python function summarizes `mcp_directory_server_updated` activities from the Compliance API endpoint `GET /v1/compliance/activities`. That activity type records an organization changing its MCP (Model Context Protocol) directory listing, and `action` says what changed.

```python
LABELS = {
    "credential_set": "new credential added",
    "credential_rotated": "existing credential replaced",
    "credential_cleared": "existing credential removed",
}

def summarize(activity):
    kinds = ", ".join(activity["credential_types"])
    return f"{LABELS[activity['action']]}: {kinds}"
```

**The lookup fails on valid input.** `action` can also be `edited`, `submitted`, `pending_edit_discarded` or `unspecified`, and new values may be added over time. The function needs a fallback.

**`credential_types` is optional.** For a credential action it lists the kinds that changed: `client_id`, `client_secret`, `header` or `unspecified`. Indexing it directly raises an error when it is absent.

**The labels claim too much.** Normally the three actions mean that a sign-in credential was stored, replaced or removed. When it isn't known what was stored before, however, `credential_set` can refer to a client ID that was already there, `credential_rotated` to a credential stored for the first time, and `credential_cleared` to the removal of something that wasn't there. The words "new" and "existing" should go.

**The summary cannot grow more detailed.** Credential values, client IDs and header names aren't recorded, so the kind is the finest detail available.

```python
def summarize(activity):
    action = activity["action"]
    kinds = activity.get("credential_types", [])
    return f"{action}: {', '.join(kinds)}" if kinds else action
```